`thinking` and `effort` look like generation controls, yet the Claude API renders both into the prompt. Prompt caching is a prefix match on the exact bytes of that rendered prompt, so these two settings influence which cache entry a request can read. A pre-warm, meaning a `max_tokens: 0` request sent to write the cache before users arrive, is exposed to this: with values that differ from production, it can pay for an entry that production requests never hit.